An HR onboarding tool prepares Claude approval links in a morning batch and queues the callbacks for later processing. By afternoon the links are dead, and the team wants to know how long each piece lasts.

Claude Platform OAuth (beta) sets these lifetimes:

| Item | Lifetime |
| --- | --- |
| `request_uri` from the pushed authorization request (PAR) endpoint | 10 minutes, single use |
| Authorization code from the callback | 5 minutes, single use |
| `access_token` | Up to 1 hour |
| `refresh_token` | Up to 1 year from the code exchange |

The tool should therefore request the `request_uri` when the person is ready to approve, and exchange the code as soon as the callback arrives. Refreshing doesn't extend the refresh token's lifetime, which still counts from the code exchange.

For scheduling renewals, the response outranks the table: where it gives `expires_in` or `refresh_token_expires_in`, both in seconds, the tool reads the lifetime from that field.